**Q: I'm brand new to the Zoom Windows Meeting SDK and the pile of interfaces is overwhelming. Is there a simple way to think about finding the right one?**

Treat the hierarchy as a navigation map. That is how the singleton hierarchy guide in the partner-built Zoom plugin (Anthropic's knowledge-work-plugins repository) sums it up: start at a service, drill down to the feature you need, then call methods. Deeper levels give more specialized operations. You traverse to objects instead of constructing them.

Creating a breakout room shows the pattern, with `meetingService` as the starting `IMeetingService`:

```cpp
IMeetingBOController* boCtrl = meetingService->GetMeetingBOController();
IBOCreator* creator = boCtrl->GetBOCreatorHelper();
if (creator) {
    // Only hosts get a valid creator
    creator->CreateBreakoutRoom(L"Room 1");
}
```

One level further down, `IBatchCreateBOHelper` specializes in creating rooms in bulk. Controllers return `nullptr` if you are not in a meeting, so fetch them after joining.